**Faster than what, in seconds?**

An eval finds that a new prompt makes a Claude-powered app 33% faster than baseline. The app's owner still doesn't know what production will feel like, because that percentage fits a 2 s turn as easily as a 20 s one. Raw figures answer the question, for instance "19.8 s/turn, $0.031/call, 480 output tokens", and the percentage can follow as context. Leading with raw values is the rule for side-channel metrics, the speed, cost and token measurements kept next to quality.